**Explain like I'm tired: how can a Python request with a read timeout hang forever while polling Claude Managed Agents events?**

The timeout measures the gap between bytes, not the age of the request. In both `requests` and `httpx` the read timeout is per chunk, and it starts over every time a byte arrives. With `timeout=(5, 60)` or `httpx.Timeout(120)`, a response that keeps dribbling data never trips the limit, so the call can stay blocked indefinitely.

The dribble can come from heartbeats, a wedged chunked-encoding body, or a misbehaving proxy. Neither setting is a wall-clock cap. Either enforce a deadline yourself at the loop level, or use the SDK's `client.beta.sessions.events.stream()` and `client.beta.sessions.events.list()`, which handle timeout and retry sanely.